The Claude 3 models, Haiku, Sonnet and Opus, were each optimized for a different level of speed and intelligence, according to Anthropic's Sourcegraph case study. The case study said each one excelled at different functions within Cody, the AI coding assistant built by Sourcegraph, while helping Sourcegraph keep its costs low without compromising quality.